The paging table in the ONCALL.md template of Anthropic's On-Call Kit has four columns, with placeholders for the team's values:

```
| Signal | Page when | Sustain | Exempt when |
|---|---|---|---|
| {{e.g. pipeline error rate}} | {{> N%}} | {{M min}} | {{known deploy window; see Deploy windows}} |
```

The criteria are written in plain English on purpose, so judgment clauses like "not during a known deploy window" are allowed. Anything observed that does not trip the criteria is logged to `lessons.md` for the morning sitrep (situation report) instead, following rule 3 of the kit's CLAUDE.md.